**Q: If we let everyone make Claude skills, won't we end up with duplicates and junk? I'm leaning toward locking creation to admins.**

For most teams, the best balance is the guided-creation posture: people create skills (instructions that tell Claude how to do a specific task) freely, but promoting a skill to org level goes through a review. Three practices keep the library clean alongside that. Namespace skills by department. Run quarterly curation reviews, where the best skills get promoted to plugins (packages of skills and connectors), stale ones are archived and duplicates are merged. And use the champion model, in which trusted power users build for their teams and carry out that curation for their department.